Players use a board game community's bot to settle rules disputes. The bot searches the web and finds the right online rulebook, but the deciding paragraph sits deep in a long page, and the few lines in the search result never include it. Players want the actual wording quoted.

Adding web fetch next to web search in the Claude API request fits this case. The pairing is useful when the answer lives in long-form content, such as documentation pages, articles or specifications, that a search snippet can't fully capture. Web search surfaces candidate URLs, and web fetch pulls the complete page so that Claude can cite specific passages.

```json
{
  "tools": [
    { "type": "web_search_20260209", "name": "web_search" },
    { "type": "web_fetch_20260209", "name": "web_fetch" }
  ]
}
```